A page break should never fall between a task's prompt and its stimulus, supports or answer box. The `k12-lesson-plan-creation` skill (repository anthropics/k12-teacher-skills) prevents that by wrapping those pieces in a `group` block in its `lesson.json` file. When students are to read an excerpt from a primary or secondary source, the excerpt and its title, author and date are entered as a `source_card` block.

```json
{"type": "group", "blocks": [
  {"type": "source_card", "title": "…", "author": "…", "date": "…", "excerpt": "…"},
  {"type": "answer_box"}
]}
```